**Q: I heard Anthropic's commerce agent repo comes with tooling for writing evals, not just sample agents. True?**

That is correct. The reference repository, `anthropics/commerce-agents`, includes a Claude Code plugin with an eval-authoring skill built with Anthropic's recommended eval approach. The repository accompanies "A guide to the anatomy of effective commerce agents," published September 2, 2026. It contains both a consumer agent, which shops on the buyer's side, and a merchant agent, which serves the business, with runnable examples for retail, travel, telecom, and entertainment. Anthropic describes it as a blueprint holding the harnesses, patterns, and guardrails an engineering team needs to get a commerce agent running in days.